**A letter to a new teammate about hidden instruction channels in Claude Managed Agents (beta)**

Dear Tomás,

You asked why we review resources as closely as prompts. Some text reaches an agent as instructions or as trusted memory without anyone on our team typing it. There are four routes to learn.

The first is skills. When a GitHub repository is mounted, an agent that has the `read` tool loads skills from the repository's `.claude/skills` directory as agent instructions. Nothing reviews them first. A mounted repository is a concern with any tool the agent holds, so we mount only repositories we trust.

The second is instruction files. In a cloud environment, using `read` on a file can also load `CLAUDE.md` and `AGENTS.md` as instructions. They come from that file's directory and from every parent up to the sandbox's working directory. You will not find a switch for this, because disabling `read` is the only way to stop it. We therefore handle any repository, package or archive that an outsider can write as untrusted input.

The third grows out of the second. Those files can reference others with `@` and a path, as in `@docs/setup.md`, and the referenced files load too, as far as five references deep. The path is not confined to the project, so `@/etc/hosts` is a possible target, as is anything else in the sandbox.

The fourth works across time. A memory store attaches as `read_write` by default, and later sessions read what was saved as trusted memory. When an agent reads any outside text, attach the store as `read_only` unless writing is required.

Regards,
Hana